The operations team behind a price-comparison site sees storage use in its Kubernetes cluster climbing every day. The growth began when a developer set an agent to check retailer prices once an hour on the company's self-hosted Claude Managed Agents server.

That hourly job is a scheduled deployment, and the server starts a new session for each of its runs. The server doesn't archive the sessions of finished runs. On Kubernetes, each of those sessions keeps a 10 GiB volume unless `sandbox.workspace.size` is changed. Twenty-four runs at 10 GiB apiece add 240 GiB a day, and the total keeps rising until the volumes are freed.

Two actions address it. The team frees the volumes of the finished sessions to recover the space already taken. It can also change `sandbox.workspace.size` so that sessions get a volume size other than the 10 GiB default.